**Settings levels in the Claude Tag Slack channels data source**

The Anthropic Terraform provider, which is in public beta, includes a data source named `anthropic_beta_claude_tag_slack_channels` that lists the channels of one Slack workspace. Each returned item has a `settings` object and a `sources` object. For each setting, `sources` names the settings level that the value in `settings` comes from.

Two members of `sources` show how this works. The first, `items.sources.guest_policy`, reports the settings level behind a channel's `guest_policy`. It has six read-only members: `default`, `slack_channel`, `slack_default`, `slack_grid_channel`, `slack_parent_channel` and `slack_workspace`.

The second, `items.sources.instructions`, is a list rather than a single object, because several levels can contribute text to a channel's `instructions`. The list runs broadest first, in the order the text is joined, and it is empty when no level contributes. Every entry in it has the same six read-only members as `items.sources.guest_policy`.

These six members do not all carry data of their own. Under both `guest_policy` and `instructions`, the schema lists no nested attributes for `default` or `slack_default`. The channel and workspace members, by contrast, hold identifiers. For example, `slack_channel` has one read-only string, `slack_channel_id`, which is the channel's identifier and starts with `slch_`. Its full paths are `items.sources.guest_policy.slack_channel.slack_channel_id` and `items.sources.instructions.slack_channel.slack_channel_id`.